Dependencies install cleanly with Bun on Tomás's laptop, yet the same step misbehaves in his Claude Code cloud session. He has confirmed that the environment isn't cut off from the network, and he is about to start rewriting his install script line by line.

The script may not be at fault. In Anthropic-hosted cloud environments, the traffic leaving the session's VM goes through a security proxy, and certain package managers don't work correctly with it. Bun is one of them. This is a caveat for SessionStart hooks, the commands Claude Code runs when a session starts or resumes, which otherwise behave in the cloud as they do locally apart from a few other limits.

So when an install hook fails in an Anthropic-hosted environment, Tomás should treat compatibility between his package manager and the security proxy as a possible cause.